# Troubleshooting: no `relay authenticated` after a connect token swap on Docker Compose

**Situation.** A connect token for a Claude Enterprise MCP tunnel leaked, an Owner revoked it and issued a replacement, and a Docker Compose host still doesn't look connected. A connect token is what a host presents to connect to the tunnel, and a host whose token was revoked stays disconnected until it has a new one. Run every command below from the install's deployment directory.

**Check the token file.** The new token belongs in `data/connect-token`. List it:

```bash
sudo ls -l data/connect-token
```

Right after a successful write, the listing shows the current time and a size above zero. If it shows an older time or an empty file, store the token again. The write pipes the token to `install`, which sets mode `0400` and owner and group `65532`:

```bash
(
  sudo -v && printf 'Connect token: ' && read -rs TOKEN; echo
  [ -n "$TOKEN" ] && printf %s "$TOKEN" |
    sudo install -m 0400 -o 65532 -g 65532 /dev/stdin data/connect-token &&
    sudo ls -l data/connect-token
)
```

**Check that the client was recreated.** Storing the file is followed by this step:

```bash
docker compose up -d --force-recreate --no-deps tunnel-client
```

**Read the log.** Run `docker compose logs tunnel-client`. A good result meets two conditions: `relay authenticated` is present, and no line says `at capacity`. If either condition fails after the steps above, look up the cause among the tunnel client errors in the MCP tunnels documentation.